So that every tracked task can be finished and assigned to a single owner, actions in an international hiring plan are kept separate and never merged into a combined entry. Each action that comes out of Steps 2-4 of the planning workflow becomes its own open item in the expansion tracker file. Claude receives this one-item-per-action instruction from the international-expansion skill, which ships in the employment-legal plugin of Anthropic's claude-for-legal repository.